Claude plans differ in whether they include monthly Claude API credits and in how large those credits are. Max provides $100 USD a month, and Ultra provides $200 USD. Team provides one pooled balance that tops out at $500 USD, and the discounted Team plans (Nonprofit and Scientists) follow the same rule as regular Team. Free, Pro, and Enterprise plans aren't eligible for these credits.